Computer use, the Claude tool that provides screenshots and mouse and keyboard control of a desktop, comes with a responsibility toward end users. Before enabling it in your own product, tell those users about the relevant risks and obtain their consent. One such risk is prompt injection, where commands found in webpages or images might override your instructions.